**We're early CMEK adopters on Claude Enterprise. Why does search skip chats from well after setup day?**

Check the date you added the key. If your Claude Enterprise organization added its customer-managed encryption key (CMEK) before December 10, 2026, then content added between key setup and December 10, 2026 might be missing from search until that content is next updated.

For example, an organization that added its key in October 2026 might find that a chat added in November 2026 doesn't appear in results until its next update. This window applies only to keys added before December 10, 2026. A separate, shorter gap doesn't depend on that date: content added on the day you add your key might also be missing from search until it's next updated.